**Miro connector: acting on feedback**

The Miro connector for Claude has a use case called "Act on feedback agentically", in which Claude takes actions on a Miro board's comments. Claude can read comments, resolve them and reply in-thread. It can also convert scattered team discussion into a clear list of action items, and that list is placed right on the board.